**Choosing a request when the role is already known: Claude Compliance API**

A developer working with the Claude Compliance API who holds an organization identifier (`org_uuid`) and a role identifier (`role_id`) can address that role in two ways. The choice depends on whether the question is about the role or about its permissions.

*If the goal is to fetch the role itself,* the endpoint is Get Compliance Role. The path stops at the role identifier, and the call retrieves that one role:

```
GET /v1/compliance/organizations/{org_uuid}/roles/{role_id}
```

*If the goal is to see which permissions the role has,* the endpoint is List Compliance Role Permissions. The same two identifiers go in the same positions, and `/permissions` follows them:

```
GET /v1/compliance/organizations/{org_uuid}/roles/{role_id}/permissions
```

Before sending either request, three details are worth checking. The method is GET for both. The organization identifier comes before the role identifier in the path. The final segment decides the operation, so leaving off `/permissions` turns a permissions request into a request for the role.

When naming types in client code, it helps to know the object names used in the Roles reference. It defines `RoleRetrieveResponse` and `RoleListResponse`, and it gives both objects the same one-line description, "Role information for compliance responses." Both names start with the singular `Role` and end with `Response`.